A sales rep who wants a full strategic plan for a single account can supply either the company's name or its domain and have Claude build the plan from Common Room data. The argument hint for this job reads `<company name or domain>`, and the stated description is "Generate a comprehensive strategic account plan". The command that does it is `generate-account-plan`, part of the partner-built Common Room plugin in the GitHub repository anthropics/knowledge-work-plugins, which Anthropic publishes.